A job-listing importer expects JSON matching its schema, but answers from its backup model arrive as loose prose. The backup's config contains `"output_config": null`.

That `null` is the cause. Server-side fallback, the beta Claude API feature that retries safety-classifier refusals, normally carries the structured outputs format to the fallback model. An entry in `fallbacks` clears it in these cases:

- With `server-side-fallback-2026-07-01`: a `null` `output_config` or a `null` `format`.
- With `server-side-fallback-2026-06-01`: an `output_config` that has no `format`.

Removing the `null` restores the format. The importer should handle two more cases. A request with a schema might get no fallback at all. And when a refusal comes partway through a stream, unfinished JSON can precede the `fallback` block, so the parser reads the last `text` block.